Claude's high-resolution vision tier applies to Claude 4.7 and later models, for example Claude Opus 5.6. It permits a long edge of 2,576 px and 4,784 visual tokens per image, a visual token being a 28×28-pixel patch. All other models, for example Claude Haiku 4.5, use the standard tier, which permits a 1,568 px long edge and 1,568 visual tokens. High resolution is automatic on the models that have it; there is no beta header to send and no client-side opt-in.